# Design Note: Where Credentials and Model Choice Go in a Java Service Calling Claude

A Java service that needs the Claude API can use the Anthropic SDK for Java, which exists to give Java applications that access. This note describes where two decisions are placed in such a service: the API key and the model.

## The key is supplied by the environment

`AnthropicOkHttpClient.fromEnv()` builds a client configured from the `ANTHROPIC_API_KEY` environment variable. Whoever launches the service sets that variable, and the code contains no key.

```java
import com.anthropic.client.AnthropicClient;
import com.anthropic.client.okhttp.AnthropicOkHttpClient;

AnthropicClient client = AnthropicOkHttpClient.fromEnv();
```

Two names are involved. `com.anthropic.client.okhttp.AnthropicOkHttpClient` does the creating, and `com.anthropic.client.AnthropicClient` is the type of the variable. Only the code that calls `fromEnv()` needs the first import, while code that is handed an existing client declares it with the second.

## The model is named in the request

In this design the model is selected while the request parameters are built. The `MessageCreateParams` builder has a `.model(...)` method, and it accepts a constant of the `Model` class, for example `Model.CLAUDE_OPUS_5_6`.

```java
MessageCreateParams params = MessageCreateParams.builder()
    .maxTokens(1024L)
    .addUserMessage("Hello, Claude")
    .model(Model.CLAUDE_OPUS_5_6)
    .build();
Message message = client.messages().create(params);
```

The two decisions meet on the last line. The client, configured from the environment, sends the parameters that name the model, and `create` returns a `Message`.